The Bubble MCP (beta), through which Claude builds apps on Bubble, exposes named tools that Claude can call. Bubble's Claude marketplace listing includes eight concerned with creating apps and their interface:

```
create_app
check_app_name
create_branch
create_element
create_mobile_view
create_color_token
create_font_token
assign_style
```

Going by their names, they cover apps, app names, branches, elements, mobile views, color and font tokens, and styles.